Six different mistakes lead to the same result when a workload exchanges its JWT for an Anthropic token through Workload Identity Federation. Three concern verifying the token: `iss` not equal to the registered `issuer_url`, trouble with the issuer's key set (JWKS) or signing key, and an expired `exp`. Three concern the federation rule: claims that miss its `match` block, a rule that is nonexistent, archived or unauthorized for that JWT, and no `workspace_id` when the rule is enabled for several workspaces or all. Each one yields `401 authentication_error`.